**`ncr_part_differs` and `ncr_dated_before_wo`**

`ncr_part_differs` and `ncr_dated_before_wo` are the integrity checks that the data-consolidate skill in Claude for Manufacturing runs on the `ncrs` tab, which holds nonconformance reports (NCRs). `ncr_part_differs` fires when the NCR's part is not the part the ERP holds for the production work order the NCR cites; both parts are shown, and the NCR's part label is not trusted for same-part history. `ncr_dated_before_wo` fires when the NCR is dated before the first output recorded for the work order it cites; both dates are shown, and the NCR is not used to date the defect.